**Q: I'm calling `$.telemetry.log` from an official Claude Code plugin. If my entry is malformed, I assume the row just gets dropped silently and my promise resolves anyway?**

No, the promise rejects. Claude Code's `telemetry` mod has hooks on `telemetry.log` and `telemetry.mark` that sit beneath its gate, the check on which plugin is calling. Those hooks inspect the entry. A valid one has its row queued, and the hook answers `{ value }`. An entry that breaks a rule gets `{ deny }` with the reason, so your promise rejects and names that reason. An event name that is not a snake_case token, or an entry with more than 20 properties, is refused this way before anything is queued.